No stored secret is needed when a Claude Managed Agents agent calls an OAuth-protected MCP server under its own identity. The agent can use a signed grant with a short lifetime for the call. These are named workload authorization grants, and they are listed under vaults, the Claude Managed Agents stores that hold per-user credentials for third-party services.